**`return_code` in `bash_code_execution_result`**

`return_code` reports the outcome of a Bash command that Claude ran with the Claude API code execution tool. A value of 0 means the command succeeded, and any non-zero value means it failed. Two neighboring fields carry the text: `stdout` holds output from successful execution, and `stderr` holds error messages if execution fails.

```json
{
  "type": "bash_code_execution_result",
  "stdout": "42\n",
  "stderr": "",
  "return_code": 0,
  "content": []
}
```